# Questions about firewall logs from Claude Desktop on 3P

**Why does a device send `HEAD` requests to our model inference host?**
Claude Desktop on third-party (3P) does this after a local Code session has lost its connection to that host. The requests are sent without an API key, a token, or any conversation content. When the host responds, Claude Desktop sends **Try again** in the session, up to three times.

**We use the Claude API as provider. Why do we never see `platform.claude.com`?**
That host is the browser sign-in page, and the app contacts it only when neither a static key nor a credential helper is configured. If you move to browser sign-in, allow it together with the rest of the **Sign in with Claude Console** hosts. The in-app **Egress** list, which computes an allowlist from your settings, can leave those hosts out, so add them by hand.

**What are the connections to `www.google.com` and `*.gstatic.com`?**
They fetch connector and site icons. These hosts belong to the non-essential services, which need firewall entries while `disableNonessentialServices` is `false`.

**Which traffic belongs to artifact previews?**
The preview iframe is served from `www.claudeusercontent.com`, and its assets come from the CDNs `cdnjs.cloudflare.com`, `fonts.googleapis.com`, and `cdn.jsdelivr.net`. These too are needed while `disableNonessentialServices` is `false`.

**Our Linux devices contact `gvt1.com` hosts. Is that expected?**
Yes. On Linux, the spellcheck dictionary download starts at `redirector.gvt1.com` and is redirected to hosts matching `*.gvt1.com`. Allow both entries while `disableNonessentialServices` is `false`.